Kenji, a research software engineer at a university lab, has described the lab's literature-search agent in files and set it up once from his laptop. Next he wants the lab's automated pipeline to repeat the process, and he is worried about ending up with a second copy of the agent in place of an updated one.

What prevents this is `claude-lock.json`, the lockfile written by the `ant apply` command. That command was added in version 1.30.0 of the ant CLI and announced by Anthropic on September 3, 2026. Anthropic's instruction is to commit the lockfile to the repository, so that later runs update the same resources instead of creating new ones. This holds whether the later run happens on a local machine or in CI (continuous integration, the automated pipeline).

Kenji therefore commits `claude-lock.json` alongside the files that describe his agent.